When a request trips one of Claude Sonnet 5.5's safety classifiers, the Claude API still answers with a normal response. The decline therefore has to be recognized from the content of that response. A support tool that logs outcomes, for instance, can check whether the stop reason marks a decline and record which policy area was involved. The marker to check for is `stop_reason: "refusal"`, and the policy area is the refusal category found in `stop_details.category`.